The formatting checklist of the comps-analysis skill (market-researcher plugin, anthropics/financial-services) covers documentation of inputs as well as appearance. Every hard-coded input cell, meaning a cell that holds a typed value rather than a formula, should have a comment that gives one of two things: the exact data source, or an explanation of the assumption behind the number. The checklist also says to add hyperlinks to cells where applicable, pointing to SEC filings, data provider pages or reports.